**What's `BetaManagedAgentsAgentParams` for? I've seen Java sessions started with just an ID.**

Both forms are valid ways to tell a Claude Managed Agents session which agent to use. In the Anthropic Java SDK, the session parameters for `client.beta().sessions().create` accept the agent as a plain ID:

```java
.agent(agent.id())
```

They also accept it as a typed object, built with `BetaManagedAgentsAgentParams.builder()...build()`. That class is imported from the beta sessions package:

```java
import com.anthropic.models.beta.sessions.BetaManagedAgentsAgentParams;
```

Whichever form you choose, the agent has to exist before the session is created. Create it once with `client.beta().agents().create()`, store the returned ID, and keep that create call out of the request path.